**I'm a developer, not an admin. I opened our self-hosted Claude Managed Agents server in a browser and got a message that logging in isn't set up. Did I break something?**

The message is about the server's setup. When the console says that logging in isn't set up on this server, an administrator needs to set up sign-in, so pass the message along to one.

It is a one-time job: the administrator sets up single sign-on including the terminal login, serves the console over HTTPS, and adds the console's address to the application in the identity provider. The server API key won't get you past the message, since the console doesn't accept it. Once sign-in is configured, open the console and click **Continue with SSO**.